**When AWS credentials are refused on an SSH host**

A named AWS profile is refused at session start on a Windows host, with `inferenceBedrockAwsDir` outside the user's home directory, or with the folder `~/.aws` and `inferenceBedrockProfile` missing. AWS sign-in (IAM Identity Center) is refused on Windows hosts too. Both kinds need a Linux or macOS host and a sign-in there, and versions before Claude Desktop 20.12914.0 support just the Amazon Bedrock named profile. The alternatives are a credential helper, an API key for Claude Platform on AWS, or a bearer token or identity provider sign-in for Amazon Bedrock. This covers both providers in SSH remote sessions of Claude Desktop on third-party (3P).